# Design note: SDK version targets for Claude API version 2026-10-21 across four languages

**Context.** Our services call the Claude API through Anthropic's C#, Java, TypeScript, and Ruby SDKs. We are moving them from API version `2023-06-01` to `2026-10-21`. The release number that introduces the new API version differs by language, so one shared number cannot be applied everywhere.

**Targets.** Each row lists the first release that uses `2026-10-21`.

| Language | Core package | Version |
|---|---|---|
| C# | `Anthropic` | 13.0.0 |
| Java | `com.anthropic:anthropic-java` | 3.0.0 |
| TypeScript | `@anthropic-ai/sdk` | 1.0.0 |
| Ruby | `anthropic` gem | 2.0.0 |

**Decision: companion packages move with the core.** A companion package here means a separate Anthropic library used alongside the core SDK, such as one for a cloud platform.

In C#, the companions are numbered differently from the core. `Anthropic.Bedrock`, `Anthropic.Vertex`, `Anthropic.Foundry`, `Anthropic.Aws`, `Anthropic.GoogleCloud`, and `Anthropic.Mcp` go to 1.0.0, and that version needs `Anthropic` 13.0.0. A successful install proves little: an earlier companion installs next to 13.0.0 and can still fail once it runs. Reviewers should read the version of each companion in the upgrade change.

Java uses matching numbers. `anthropic-java-bedrock`, `anthropic-java-vertex`, `anthropic-java-aws`, `anthropic-java-foundry`, `anthropic-java-google-cloud`, and `anthropic-java-mcp` each have a 3.0.0 that goes with `anthropic-java` 3.0.0. Every one that a service uses is raised in the same change as the core artifact.

Our TypeScript and Ruby services use only the core library, so their dependency change is a single package: `@anthropic-ai/sdk` to 1.0.0 and the `anthropic` gem to 2.0.0.